# Same Path, Different Method: Comparing the Federation Issuers Endpoints

The Claude API groups five federation issuer operations (create, list, get, update and archive) beneath `/v1/organizations/federation_issuers`. Four of the five form two pairs. Within each pair the path is identical and only the HTTP method differs.

| Path | GET | POST |
|---|---|---|
| `/v1/organizations/federation_issuers` | List Federation Issuers | Create Federation Issuer |
| `/v1/organizations/federation_issuers/{federation_issuer_id}` | Get Federation Issuer | Update Federation Issuer |

**The collection path.** With no identifier in the URL, a GET request lists federation issuers and a POST request creates one.

**The single-issuer path.** Once `{federation_issuer_id}`, the placeholder for one issuer's ID, is appended, the request targets that issuer. GET retrieves it, and POST updates it.

Reading the table by column shows another contrast. Both GET calls read, and they differ in reach: `GET /v1/organizations/federation_issuers` covers the list, while `GET /v1/organizations/federation_issuers/{federation_issuer_id}` covers one issuer. Both POST calls write, and they differ in target: `POST /v1/organizations/federation_issuers` makes a new issuer, while `POST /v1/organizations/federation_issuers/{federation_issuer_id}` changes the issuer named by the ID.

Authorization does not vary across the table. Listing, creating, getting and updating each require an OAuth access token with the `org:admin` scope. Archive, the fifth operation, falls outside these two pairs because it has a path of its own.